# Code Review: Google Cloud Backend Mismatch in a Java Service

**Change under review.** A service built on the Anthropic Java SDK is meant to use Claude Models on Google Cloud (Anthropic managed). The pull request contains:

```kotlin
implementation("com.anthropic:anthropic-java:3.27.0")
implementation("com.anthropic:anthropic-java-vertex:3.27.0")
```

```java
AnthropicClient client = AnthropicOkHttpClient.builder()
    .backend(VertexBackend.fromEnv())
    .build();
```

**Comment 1: the structure is right.** The platform artifact sits beside `anthropic-java` with an identical version number, and the `Backend` (the platform-specific implementation) goes in through `.backend()`. That is how the SDK wires up each supported cloud.

**Comment 2: the backend is for the other offering.** `VertexBackend` and `anthropic-java-vertex` serve the *Google managed* version of Claude Models on Google Cloud. `VertexBackend.fromEnv()` looks for `CLOUD_ML_REGION` and `ANTHROPIC_VERTEX_PROJECT_ID`, with Application Default Credentials. `VertexBackend.builder()` belongs to that same offering, so switching to it would not resolve the mismatch.

**Comment 3: suggested fix.** The *Anthropic managed* version has its own artifact and class:

```kotlin
implementation("com.anthropic:anthropic-java:3.27.0")
implementation("com.anthropic:anthropic-java-google-cloud:3.27.0")
```

```java
AnthropicClient client = AnthropicOkHttpClient.builder()
    .backend(GoogleCloudBackend.fromEnv())
    .build();
```

The deployment environment has to change as well. `GoogleCloudBackend.fromEnv()` gets its settings from `ANTHROPIC_GOOGLE_CLOUD_WORKSPACE_ID`, `ANTHROPIC_GOOGLE_CLOUD_PROJECT`, and Google Application Default Credentials. You can also create the backend with `GoogleCloudBackend.builder()`. Please mention in the pull request description that `GoogleCloudBackend` is in beta.

**Comment 4: verifying the change.** Turn on SDK logging for the test run by exporting `ANTHROPIC_LOG=info`. Use `ANTHROPIC_LOG=debug` if you want more verbose output.